SEP-2148 (MCP Contributor Ladder, created 2026-01-15) introduces a formal ladder of roles for the Model Context Protocol project and is backward compatible. It establishes new processes and leaves existing structures unmodified. As a consequence, people who were already contributing to MCP retain the access and standing they had.